**Two kinds of 400 when moving to Claude Fable 5.2**

After a switch to Claude Fable 5.2, a 400 can come from two unrelated places, and a preserved-thinking measurement is only meaningful once they are told apart.

| | Rejected request shape | Failed preserved-thinking check |
|---|---|---|
| When | Before the check runs | When a replayed `thinking` block no longer matches its conversation |
| Typical cause | `thinking.type` `enabled` or `disabled`; `tool_choice` of `any` or `tool`; a closing assistant prefill; non-default `temperature`, `top_p` or `top_k` | An edit to `system`, `tools` or earlier messages |
| Remedy | Convert the shape before measuring | Remove the edit |

The probe script used for replays leaves a prefill as it is and counts the resulting 400 as "not evaluated."

The second kind depends on the model. Claude Fable 5.2, Claude Mythos 5.2 and the 5.6 models enforce the check for every account, with no record-only mode; Claude Mythos 5.1 enforces it by default. On Claude Fable 5.1, Claude Opus 5.5, Claude Sonnet 5.5 and Claude Haiku 5.5 with `prefix_mismatch_behavior` unset, the error is not guaranteed. Models without preserved thinking skip the check.

To learn where current traffic stands, read production responses. Look for 400s from the check, or, on requests carrying just the `thinking-binding-controls-2026-08-01` beta header, a `thinking_mismatch_allowed` entry per failed block on requests that succeeded. The Message Batches API answers 200 in either situation.

Confirm the platform too. The Claude API, Claude Platform on AWS, Amazon Bedrock, Google Cloud Vertex AI and Microsoft Foundry do not all take betas the same way, even where the beta names match.